`httpProxyPort` and `socksProxyPort` are integer keys in `SandboxNetworkConfig`, the Python Agent SDK type for sandbox network settings. `httpProxyPort` gives the HTTP proxy port for network requests, while `socksProxyPort` gives the SOCKS proxy port. Both default to `None`. They go in the `network` dictionary of the sandbox settings. The port numbers below are examples and not defaults.

```python
sandbox_settings = {
    "enabled": True,
    "network": {"httpProxyPort": 8080, "socksProxyPort": 1080},
}
```